**From Claude's tool call to your Java code and back**

At the moment Claude requests a tool, Java code should be able to read typed fields, consult existing objects and send an answer. The Claude Java SDK's tool runner (beta), which manages that exchange, supports this with a lambda. Its parameter is a populated object of the tool's input class, so `input.location` is an ordinary field read. Being a lambda, it can reach something like a `WeatherService` the program already holds. It must produce a `BetaToolResultBlockParam.Content`; for text, call `BetaToolResultBlockParam.Content.ofString()`. Class and lambda are joined in a `BetaRunnableTool`.

```java
input -> BetaToolResultBlockParam.Content.ofString(
    weatherService.currentWeather(input.location, input.unit))
```